The hillclimb goal is what an eval-driven improvement loop for a Claude-powered app optimizes, and it is settled first because the loop behaves differently for each goal. There are four options: raise the headline metric, cut cost per request, cut latency, or move to another model and recover the headline metric on it. Raising the headline metric is the recommended choice when the eval is new and the score has obvious room.